A crossword-app developer scored two batches of generated clues a week apart and now fears that the comparison is worthless. His notes show that the first run on the Claude API used `claude-haiku-4-5`, while the second used `claude-haiku-4-5-20251001`. Did he test two separate models?

He tested one. On the Claude API, Claude Haiku 4.5 answers to both names:

```
Pinned snapshot:  claude-haiku-4-5-20251001
Alias:            claude-haiku-4-5
```

The alias is a shorter name offered for convenience, and it resolves to the pinned snapshot, which is the dated ID. Both runs therefore went to `claude-haiku-4-5-20251001`. In future score sheets he can record the dated ID so that the snapshot is named outright. These roles apply to the Claude API, and other platforms have their own ID listings for Claude Haiku 4.5.